**Whose wait is being measured? Latency in Claude API applications**

"How slow is the application?" has several answers, and three distinctions decide which one is useful.

The first is between kinds of traffic. One codebase may serve an interactive path, where a person types and waits, and a nightly job that runs unattended. Merging their timings produces one blended number that misleads. Each kind should be profiled by itself, have its candidate changes ranked by itself, and be reported by itself. Where the code carries a single kind of traffic, there is nothing to separate.

The second is between the wait a person feels and the total time a response takes. Streaming delivers a Claude API response as it is produced, and its effect falls mainly on the felt wait, with less effect on the total. It therefore suits the interactive path if that path doesn't stream already, and a proposal to add it should say which wait it shortens. On the nightly job no one is watching text appear, so streaming does not belong among that job's latency changes.

The third is between the typical task and the slow tail, meaning the few tasks that take much longer than the rest. The two respond to different levers, the kinds of change available for shortening a wait. If users complain about slow outliers, the work begins with finding out why those particular tasks are slow, before any lever is picked.

Consider a team told that "the assistant sometimes hangs." It would set the nightly job's timings aside, look at the interactive path alone, and pull out the slowest tasks to see what held them up. It would also check whether users see any output while they wait.